**Recovering the wait tool after a name collision**

Sometimes re-adding the wait tool by reference has no effect, and the Claude Messages API keeps returning `must leave the wait tool available after its last message`. Look for a `tool_addition` block that defined a custom tool called `wait`. Dropping that block works when Claude never used the tool. Otherwise each definition and past call needs a new name. Undo any `tool_removal` of the wait tool as well, and replay a thread through a new create request. The repair touches a `system` message, so if it was already sent, caching is invalidated from that point and later thinking blocks can fail the prefix check.